Twice this year, the lead of a small team that maintains a Model Context Protocol (MCP) server for a ticketing tool has guessed when the next specification version would land. He keeps a spreadsheet of rumors and wants something firmer for booking upgrade work.

SEP-3398, the MCP process proposal accepted on 2026-10-14, gives him a cadence to plan around. Specification releases occur every six months, generally on the last Tuesday of March and the last Tuesday of September. He can reserve upgrade time around those two points of the year. The word "generally" matters: the release managers, who coordinate each cycle, confirm the exact date in that cycle's published calendar. He should pencil in the last Tuesday, then replace it with the confirmed date from the calendar.